**The `anthropic-beta` header on four `/cma-server/` reads**

The `anthropic-beta` header needs one more value, `self-hosted-2026-12-01`, on four read routes under `/cma-server/` in self-hosted Claude Managed Agents 0.20.0:

- `sessions/{id}/sandbox`
- `sessions/{id}/egress`
- `environments/{id}/sandbox_options`
- `admin/model_requests/{message_id}`

Without the value, these reads return a `400` error. Add it to each such request and keep it out of your client's default headers. A deployment that runs 0.17.0 or earlier adds it after the upgrade.